**Q: My Linked billing unlink call says 404, but I can see the customer's profile in the Console. Doesn't 404 always mean the profile is gone?**

Not on that endpoint. In Claude Platform OAuth Linked billing (beta), `POST /v1/user_profiles/{id}/unlink` gives a `404` for a nonexistent user profile and also for a request sent without the beta header. The status check, `GET /v1/user_profiles/{id}`, reports a forgotten header as `400` instead, and its `404` means the profile doesn't exist. Since your profile exists, add the header:

```bash
curl https://api.anthropic.com/v1/user_profiles/uprof_01HV9Z/unlink \
  -H "authorization: Bearer $ANTHROPIC_AUTH_TOKEN" \
  -H "anthropic-version: 2026-10-21" \
  -H "anthropic-beta: user-profiles-search-2026-08-30" \
  -H "content-type: application/json" \
  -d '{"oauth_app_id": "clid_01ABcDeFgHiJkLmNoPqRsTuV"}'
```

`ANTHROPIC_AUTH_TOKEN` holds the access token of your app's operator service account.